Does the message expect an answer?

One question sorts the JSON messages of the Model Context Protocol (MCP) into their main groups: whether the sender expects something back. When a reply is expected, as with a request to read a resource, the message belongs to the request-result category. When it only reports an event, such as a change in the available tools, and needs no reply, it belongs to the notification category. MCP has these two main categories.